Two namespaces appear in the cluster of a fishing-fleet logbook service: one holds the self-hosted Claude Managed Agents server, and `cma` holds the sandboxes where agents' commands run. The engineer creating a HashiCorp Vault role typed `cma`, reasoning that agents are the ones who need the credentials.

The server's own namespace is the right one. With the `kubernetes` login method, the server logs in to Vault with its pod's service account token. Bind the Vault Kubernetes role to the server's namespace and service account, not to the sandboxes' namespace, `cma`.

```yaml
secret_store:
  type: hashicorp_vault
  address: https://vault.internal:8200
  prefix: cma-server/prod/
  kubernetes: { role: cma-server }
```

This method fits only a Kubernetes install of your own whose server pod has a service account token. It doesn't work with the server Helm chart, which gives the server's pods no such token.